**Reducing a date to its month**

To truncate a date column to the month in MySQL, format it with the day fixed at 01: `DATE_FORMAT(date_col, '%Y-%m-01')`. The other dialects use a truncation function. On PostgreSQL or Redshift it is `DATE_TRUNC('month', date_col)`, and on Snowflake or Databricks it is `DATE_TRUNC('MONTH', date_col)`. BigQuery reverses the order, with the column before the unit: `DATE_TRUNC(date_col, MONTH)`. These four spellings are recorded in `references/sql-dialects.md`, the dialect file of the data-context-extractor skill in the data plugin of Anthropic's knowledge-work-plugins GitHub repository.